`--help`, appended to a subcommand of the `ant` CLI for the Claude API, displays the flags and parameters that the subcommand accepts. It works on any subcommand, including those for beta resources under the `beta:` prefix. The first line below describes the options for creating a message, and the second covers creating an agent.

```bash
ant messages create --help
ant beta:agents create --help
```